**Q: Searches inside my project work in Claude Code, but anything outside the folder fails with a message about ripgrep being "found only by name on PATH". How do I fix that?**

Claude Code couldn't resolve `rg`, the ripgrep binary, to an absolute path. In that state it blocks searches outside the working directory, because your `Read` deny rules wouldn't cover them. The refusal reads:

```text
ripgrep was found only by name on PATH, and a search outside the working directory cannot apply your Read deny rules in that configuration
```

You have two options. Install ripgrep through your package manager so that `rg` resolves to an absolute path on `PATH`, or limit Claude's searches to locations under the working directory.